**Is there one screen that tells me who started each agent session in our workspace and what it cost?**

Yes, the Sessions page in the Claude Console at `platform.claude.com/sessions`. It lists every Claude Managed Agents (beta) session in the workspace, and each entry shows six things: status, agent, token usage, cost, creator, and creation time. The creator and cost values answer your question straight from the list. When a session needs a closer look, select it and it opens in the session viewer. Access to that viewer is limited to Developers and Admins, so a teammate without one of those roles can't open it.